A fitness studio's developer, Ingrid, wants a class panel inside Zoom to know who opened it as soon as the page loads. She would rather not run an authorization flow just to learn that.

Zoom supplies this information with the page request. When Zoom loads a Zoom App's frontend, it sends an HTTP header named `X-Zoom-App-Context`, according to the architecture reference in the partner-built Zoom plugin in Anthropic's knowledge-work-plugins repository. The header contains user and meeting context, and it allows the app's backend to identify the user without OAuth. Because the header is encrypted, Ingrid's server has to decrypt it before reading it, which takes the app's client secret. Server-side calls to the full Zoom REST API are a separate matter and still require OAuth tokens.